"We have our authorization letter, so we're covered," a system owner at a federal office tells his colleague while filling in a checklist for Specialized Access in Anthropic's Cyber Verification Program. He has not checked who reviews the system's controls, or how often.

The letter is only part of what the Government Entities provision names. Under the Specialized Access requirements, a FISMA Authority to Operate counts when it comes with an annual independent Inspector General assessment against NIST SP 800-53. He should confirm each element: the assessment is annual, it is independent and done by an Inspector General, and its benchmark is NIST SP 800-53.

With that combination, or an equivalent national scheme, the office satisfies the Managed Devices and Malware Protection, Background Checks, and Incident Procedure requirements. Without either, it must meet those three directly. All other requirements apply in both cases.